Custom aliases that name no Claude model, and Claude apps gateway servers on Claude Code before v2.1.284, don't get Claude Desktop's 1M context option automatically. You can still provide it, but first confirm that your upstreams serve the model at 1M, because the gateway performs no check. Then write the model twice under `models` in `gateway.yaml` with identical `upstream_model` maps; the picker merges the pair into a single model with a 1M choice. One entry keeps the plain ID, such as `id: corp-sonnet`, and the other adds the `[1m]` suffix, as in `id: corp-sonnet[1m]`.